**Q: I have a skill stored through the Claude API. Is there a way to pull its files back down, or can I only see metadata?**

You can retrieve the files. The Claude API has an endpoint called Download Skill Version Content, which returns one version of a skill as a zip archive. Send a GET request to:

```
GET /v1/skills/{skill_id}/versions/{version}/content
```

The download works per version, so the URL names both the skill and the specific version you want. What comes back is that version's content packaged as a zip. The endpoint is listed among the beta endpoints of the Claude API reference.